**Q: Notion's already connected to Claude over MCP. What would a skill add?**

Expertise in using it. Anthropic's "The Complete Guide to Building Skills for Claude" calls this the tool-first approach, and its example starting point is "I have Notion MCP connected." The MCP connection gives access to the service's tools, and the skill teaches Claude the optimal workflows and best practices. As the guide puts it, "Users have access; the skill provides expertise."

In the guide's Home Depot analogy, this is like picking out a new drill and asking how to use it for your specific job. The other framing, problem-first, begins with an outcome the user describes and leaves the skill to handle the tools.